**If I approve a shell command ten minutes after it was requested, does it run against the state I reviewed?**

You can't assume so in a Claude Managed Agents session with async tools, where other calls continue while one waits for approval. A `user.tool_confirmation` covers the call's input and nothing more. Files, the shell's working directory and its variables are outside the confirmation, and other calls can change them during the wait. A command with a relative path might therefore run in a different directory from the one you pictured.

Ordering isn't guaranteed either: a call you allow can start while an earlier call is still waiting. The agent can also reach the same goal by another route before you answer at all.